**Q: Bug? I resume a session in the TypeScript Agent SDK with a new `title`, and the old name still shows up.**

That's expected behavior. The `title` option is a string that sets the display title for a session, but when you resume through `resume` or `continue`, the title already persisted with the resumed session takes precedence over the one you pass.

To change the name of a session that already exists, call `renameSession()`. Keep `title` for naming a session when you start it:

```typescript
import { query } from "@anthropic-ai/claude-agent-sdk";

const result = query({
  prompt: "Analyze this code",
  options: { title: "Code analysis" },
});
```

The option's default is `undefined`.